**My chat app sits blank until Claude finishes the whole answer, which feels slow to users. Can the Claude API send the reply bit by bit?**

Yes. Add `"stream": true` to the request when you create a Message with the Claude Messages API, and the response arrives incrementally as server-sent events (SSE). Every event has two parts: a named event type, and JSON data that goes with it. One event from such a stream looks like this:

```sse
event: content_block_delta
data: {"type": "content_block_delta", "index": 0, "delta": {"type": "text_delta", "text": "Hello"}}
```

Here `content_block_delta` is the event's name, and the `data` line holds the JSON, which in this case carries a piece of Claude's text that your app can display right away.